**I'd honestly prefer to keep my whole Claude Code plugin skill in one big SKILL.md, since it's easier to edit. What's the downside?**

A single large file bloats context when the skill loads, and all the detailed content is always loaded along with it. The skill-development skill in Anthropic's plugin-dev toolkit lists this as a common mistake, using an 8,000-word SKILL.md as the bad example. Its good example splits the material:

```
skill-name/
├── SKILL.md  (1,800 words - core essentials)
└── references/
    ├── patterns.md (2,500 words)
    └── advanced.md (3,700 words)
```

With the core in SKILL.md and the rest in references/, detailed content is loaded only when needed. The skill calls this approach progressive disclosure.